**Q: Several firms in my MCP working group may be chasing the same contract. Can I ask who plans to bid?**

You can't. The Model Context Protocol (MCP) Antitrust Policy bars participants in Project Meetings (project-related or sponsored meetings, conference calls and other forums) from discussing or exchanging information on matters relating to bids or intentions to bid for particular products. Procedures for responding to bid invitations and specific contractual arrangements are prohibited subjects too. A related rule covers supply: participants must not discuss actual or projected changes in industry production, capacity or inventories. All of these prohibitions apply "in fact or appearance", so a conversation that merely looks like an exchange about bidding or capacity also breaks the MCP policy.